Identity tokens on GitHub Actions are opt-in: a job must explicitly ask for one before GitHub will issue it. That matters for Workload Identity Federation, because the GitHub token is what gets traded for the Anthropic access token used on Claude API calls. The opt-in is one line in a `permissions` block, `id-token: write`, and you can place the block on the whole workflow or on the individual job. A typical block also lists `contents: read`:

```yaml
permissions:
  id-token: write
  contents: read
```